**Prove your domain**, **Include your connectors**, and a terms checkbox are the three steps that the publish dialog box of a Linked billing app (Claude Platform OAuth, beta) might display. Each is conditional. For the first, add the supplied TXT record where you manage your domain's DNS, click **Check**, and click **Continue** once the domain reads **Proven**. The second lets you select connectors to submit with the app's review. The checkbox accepts terms, and the dialog box names the Linked Billing Beta Terms the "Linked Billing Terms". Clicking **Submit for review** finishes the submission.